Hoping to speed up a backfill of Claude activity, a developer at a hotel group creates a separate key for each regional brand and runs five workers in parallel. The workers start being told to slow down just as soon as before.

Extra keys add no capacity in the Claude Compliance API. The limit is 600 requests per minute for each parent organization, a single budget shared by every key under that parent (Compliance Access Keys plus the Admin API keys of all linked organizations) and by every `/v1/compliance/*` endpoint. Going over it returns a 429 with type `rate_limit_error`. The five workers therefore need to pace themselves against one combined total. A standalone Claude Console organization, which has no parent, gets the 600-request budget itself, shared across its Admin API keys. For a higher limit, contact your Anthropic representative.